A systems administrator wants two physical buttons on his desk, one to let Claude run a tool and one to refuse. The Hardware Buddy BLE Protocol of the Claude desktop apps supports this. Its heartbeat snapshot, the status object sent to the device, contains a `prompt` object only when a permission decision is needed:

```json
"prompt": {
  "id": "req_abc123",
  "tool": "Bash",
  "hint": "rm -rf /tmp/foo"
}
```

While `prompt` is present, the device can send one of two lines:

```json
{"cmd":"permission","id":"req_abc123","decision":"once"}
{"cmd":"permission","id":"req_abc123","decision":"deny"}
```

The desktop forwards the decision to the session manager, where `"once"` approves the tool call and `"deny"` rejects it. The `id` must match `prompt.id` exactly, so his firmware stores the value from the snapshot and echoes it back unchanged when a button is pressed.